# Retrieving One Managed Agent with Get Agent

Get Agent is a beta endpoint of the Claude API for Managed Agents. It reads back a single agent when you already know which one you want. The method and path are `GET /v1/agents/{agent_id}`.

The endpoint has one path parameter. `agent_id` is a string that uniquely identifies the agent to retrieve, and such IDs look like `agent_011CZkYpogX7uDKUyvBTophP`. That value replaces `{agent_id}` in the path.

Agents carry a version number, and the optional `version` query parameter chooses which one you get back. It is a number in int32 format. Leave it out and the endpoint returns the most recent version of the agent. Supply it and the value must be at least 1, so `version=0` is not an allowed value.

On the Claude API, the call with curl looks like this, where `AGENT_ID` holds the agent's ID and `ANTHROPIC_API_KEY` holds your API key:

```bash
curl https://api.anthropic.com/v1/agents/$AGENT_ID \
    -H 'anthropic-version: 2026-10-21' \
    -H 'anthropic-beta: managed-agents-2026-04-01' \
    -H "Authorization: Bearer $ANTHROPIC_API_KEY"
```

No `version` appears in this URL, so the request asks for the latest version. The API key travels as a bearer token in the `Authorization` header, and the `anthropic-beta` header carries the Managed Agents beta value `managed-agents-2026-04-01`.

What comes back is a `BetaManagedAgentsAgent` object, the API's representation of a Managed Agents `agent`. In JSON it is marked with `"type": "agent"`, alongside the agent's `id` and its numeric `version`.